A beekeeping journal app lets users fix typos in anything they've said. When someone corrects a hive number in their first message, the app patches the stored conversation and resumes. The following request sometimes comes back with a 400.

The app runs on the Claude SDK's tool runner (beta), and preserved thinking explains such an error. On models with preserved thinking, an edit to an earlier message invalidates the thinking blocks that come after it. Edits to the system prompt or to the tools have the same effect. The next request can then get a 400 error.

Checking the request for a thinking setting won't rule this out, because the error can occur even if you didn't ask for thinking. Avoid editing what the runner already sent. Depending on the SDK, the app can append the correction as a new message.